**Finding the log on three operating systems**

A help-desk technician at a marketing agency supports copywriters on Macs, accountants on Windows, and one web developer on Linux. Several report that Claude complains about its settings at launch, and she has been searching each disk for anything with "Claude" in the name.

The app is Claude Desktop on third-party (3P), and a configuration error there means it read the configuration but can't use it. She can investigate inside the app under **Help → Troubleshooting**, or open the application log directly:

| Platform | Log file |
|---|---|
| macOS | `~/Library/Logs/Claude-3p/main.log` |
| Windows | `%LOCALAPPDATA%\Claude-3p\Logs\main.log` |
| Linux | `~/.config/Claude-3p/logs/main.log` |

Possible causes to keep in mind include a required key for the chosen provider that is missing or invalid, and a managed `inferenceProvider` value that the app doesn't recognize.